**Questions and answers: roles, keys and profile IDs across Claude platforms**

*Our provisioning tool assigns `developer`. Will it work on Claude Enterprise?*
No. `developer` is one of the five Claude Console organization roles. There, `user` gets the Playground, and `claude_code_user`, `developer` and `billing` add Claude Code, API key management and billing management respectively. `admin` combines them all and manages users. Claude Enterprise (claude.ai) has its own roles, of which the Admin API can assign `user` and `managed` and nothing else.

*Is `workspace_developer` another spelling of `developer`?*
It is a workspace role, not an organization role. The other three workspace roles are `workspace_user`, `workspace_admin` and `workspace_billing`.

*How is a customer-managed encryption key (CMEK) checked on Claude Platform on AWS?*
Attaching the key to a workspace validates it, and no standalone validate endpoint exists for external keys. Registration and attachment can also be done in the Claude Console.

*What about CMEK on Claude Models on Google Cloud (Anthropic managed)?*
Use the Claude Console to register, verify and attach keys, and to manage workspaces. That platform omits most Admin API endpoints and doesn't accept Admin API keys.

*Amazon Bedrock returned a 400 after we added a user profile ID. What should we check?*
A user profile ID attributes a request to one of your end customers. Bedrock expects it as the top-level body field `user_profile_id`, in place of the `anthropic-user-profile-id` header. Confirm that the model and endpoint take the field, because those that don't can answer with a 400.